To detect that a `claude -p` run or an Agent SDK session turned down a call from a Claude Code mod, look in a different place for each method. A `drop` field on the resolved value, as in `{ drop: 'the run reached its --max-turns limit' }`, marks a refused `$.prompt.submit`. A `deny` field holding the reason marks a refused `$.agent.spawn`. For `$.command.run` there is no resolved value to inspect, because the call rejects, so the mod catches the error and finds the reason at the end of its message.